Being unable to create a Claude Developer API key has different remedies, depending on why. A missing or disabled **Create key** button, or a message that you lack permission, is a matter for an organization admin: they can give you another role, alter the key creation settings, or make a service account key for the workload. Holding the organization user role has a self-serve fix if you're a Workspace Admin, Workspace Developer, or Workspace Limited Developer somewhere. Click **Create key** in the Claude Console, choose **Somewhere else** should other connection methods appear first, and select that workspace under **Scope**.